Reaching a scheduled refresh date does not by itself send anything to custodians in the claude-for-legal litigation-legal plugin. The arrival of `next_refresh` is followed by a human step, in which the user looks over any scope changes, and only afterward does the refresh notice go out. "Auto-refresh without review" is listed among the things that the `legal-hold` skill does not do.